**Case study: one uploaded rubric, three companies (Python SDK)**

An equity research desk wants discounted cash flow (DCF) models for several retailers, all judged by the same standard. It uses outcomes, the beta Claude Managed Agents feature in which an agent iterates on a task until its work satisfies a rubric, a markdown list of scoring criteria.

The desk had no written standard, only a past model that everyone trusted. It showed that model to Claude, asked what made it good, and converted the answer into `/tmp/rubric.md`. Starting from a known-good artifact often yields a better rubric than writing criteria from nothing.

A rubric can travel inline, as `{"type": "text", "content": RUBRIC}`, where `RUBRIC` is the markdown string. Because the desk needs the rubric in many sessions, it uploads the file once through the Files API and refers to the ID. The `agent` and `environment` objects below were created separately beforehand.

```python
from pathlib import Path
from anthropic import Anthropic

client = Anthropic()
rubric = client.files.upload(file=Path("/tmp/rubric.md"))

for company in ["Costco", "Walmart", "Target"]:
    session = client.beta.sessions.create(
        agent=agent.id,
        environment_id=environment.id,
        title=f"Financial analysis on {company}",
    )
    client.beta.sessions.events.send(
        session_id=session.id,
        events=[
            {
                "type": "user.define_outcome",
                "description": f"Build a DCF model for {company} in .xlsx",
                "rubric": {"type": "file", "file_id": rubric.id},
                "max_iterations": 5,
            }
        ],
    )
```

Only the title and the `description` change from one company to the next. The `rubric` field is required on each event. The `max_iterations` field is optional: the desk sets 5, the default would be 3, and no value above 20 is allowed.